Players of an escape-room hint bot complain that it sometimes forgets every clue they have found. The bot asks the Claude API for a summary, checks that the status code is 200, and then deletes the old messages.

The status check is too weak for on-demand compaction (beta `compact-2026-09-04`, requested with `"compaction": {"type": "summarize"}`). When the API cannot write a summary, it still answers with HTTP 200. In that response `content` is empty, no `compaction` block exists, and `stop_reason` is whatever the summarization call itself ended with, such as `max_tokens` or `refusal`.

Before discarding anything, the bot should confirm that `stop_reason` is `"compaction"` and that the signed `compaction` block is present. Without the block there is nothing to stand in for the old messages, so the full history has to stay.